Camille, a platform engineer, permitted a single staging server for remote coding sessions. She then notices that sessions on that server follow different rules from the ones she configured in the desktop app, and that they can still reach other machines.

Both observations match how `sshHostAllowlist` works in Claude Desktop on 3P (third-party). This managed key turns on SSH sessions in Code, the app's coding surface, for the hosts it lists. It does not limit network access, so it is the wrong tool for keeping a session away from other machines.

The differing rules come from the staging server. An SSH host's own Claude Code managed settings replace the app's rules, unless they set `parentSettingsBehavior` to `"merge"`. Camille adds this to the Claude Code managed settings on the host:

```json
{
  "parentSettingsBehavior": "merge"
}
```